**One CA for the tunnel alone, with its certificate in a fresh directory**

Tunnel-only use and a new directory are two rules for the replacement certificate authority (CA) on a Claude Enterprise MCP tunnel that runs with a server certificate you supplied. A third concerns its type: self-signed and root, meeting all the CA certificate requirements for tunnels. Your certificate system is where the CA gets created, and `ca.crt` is the file name for its certificate. These rules make up "Create the new CA", the step that follows recording the old CA's fingerprint.